**Q: New to this. Where do I get the Office add-in for Claude for Legal, and I take it I'll need a separate conversation in each app, one for Word and another for Excel?**

The add-in is Claude for Microsoft 365, and you install it from Microsoft AppSource at https://marketplace.microsoft.com/en-us/product/office/wa200010453. Separate conversations aren't needed: a single thread can span Word, Excel, PowerPoint and Outlook.

Once it is installed, the skills from any Claude for Legal plugin that you have enabled are available from the sidebar via `/`. Connectors, which let Claude read from your systems and, where scoped, write to them, are reachable from that same surface.